**Q: We run several workers across staging and production. What's the least retry and consumer policy we should have for Zoom WebSockets?**

The Zoom plugin for Claude (partner-built, in the anthropics/knowledge-work-plugins repository) includes a WebSockets preflight runbook with a "Minimal Reliability Policy" of three rules:

- Backoff should be exponential with jitter: the wait grows between attempts, with some randomness added.
- Retries should be capped, with an alert after sustained failures.
- Only one consumer should be active per subscription stream in each environment.

For your setup, the last rule means one active consumer per subscription stream in staging and one per stream in production, however many workers are running. The runbook names no specific retry cap or delay values.